**Our company has its own OpenID Connect login. How do I make Claude Desktop on 3P sign users in with it and pass their token on to our gateway?**

Use the managed-configuration key `inferenceIdpOidc`, shown in the app as "Identity provider (OIDC)". It is an object, available since version 2.7032.0, that describes your organization's OpenID Connect identity provider. Claude Desktop on 3P uses it when `inferenceCredentialKind` is set to `external-idp`, and it sends the user's token as the Bearer credential to your gateway, proxy, or server.

One job stays on your side: whatever receives that token must check its audience, the `aud` claim. A gateway, proxy, or server that skips the audience check accepts any token from your tenant.